Each survey in a market-research tool has its own questions, so the developer builds a separate JSON output schema per survey and uses structured outputs on the Claude API to get answers in that shape. During a large import, two kinds of failure turn up.

Both can come from schema compilation, the step in which the API compiles the JSON output schema.

| Response | Meaning | Action |
| --- | --- | --- |
| 429 with error code `schema_compilation_rate_limit_exceeded` | Your organization used up its share of the time for compiling schemas | Retry later, or send fewer different schemas |
| 529 | Can mean the API can't compile your schema right now | Retry later |

Sharing one schema among similar surveys cuts the number of different schemas, which addresses the 429. A 529 does not always point to the schema, since it also signals that the API is temporarily overloaded.